**Release checklist question: what in a deploy makes Claude recompile our structured outputs grammar?**

Two kinds of change belong on the checklist for Claude 5.5 and earlier models such as Claude Fable 5.1. The grammar is the compiled form of your JSON schema, and the API caches it.

1. **The structure of the JSON schema changes.** That invalidates the cached grammar.
2. **The set of tools changes, in a request that uses both structured outputs and tool use.** That invalidates it as well, even if the output schema is untouched.

After either change, expect added latency on the first request while the grammar compiles. A deploy that alters nothing but `description` fields can stay off the list, since it leaves the cache valid.